Take the full URL of a connector, compute its SHA-256 digest in hexadecimal, keep the first 32 characters, and append `.claudemcpcontent.com`. The result, written generically as `{hash}.claudemcpcontent.com`, is the only value Claude accepts for that connector in an MCP App's `_meta.ui.domain` field. Any other value fails validation, and on the web or in Claude Desktop an error appears in place of the app. The recipe needs a URL, so it doesn't apply to a local stdio server.